A corporate development manager has purchase assumptions for a debt-funded acquisition but no spreadsheet to put them in, and asks Claude for a model without attaching a file. The lbo-model skill in Anthropic's anthropics/financial-services repository works from templates for LBO (Leveraged Buyout) models, so it tells Claude to ask before starting:

"Do you have a specific LBO template you'd like me to use? If not, I can use the standard template which includes Sources & Uses, Operating Model, Debt Schedule, and Returns Analysis."

If the manager has none and goes with the standard one, Claude is to copy `examples/LBO_Model.xlsx` as the starting point and populate it with the manager's assumptions. Had a template been attached, Claude would use that file's structure instead.